**`paths`, `document_ids`, or both**

`paths` and `document_ids` tell the browser use tool's optional `file_upload` member which files to attach; a call carries one or both. `paths` point to the filesystem of the executor, the component that runs the browser, and fit deployments where it can read your application's files directly. That is the same condition under which you fill in a download's `path`. `document_ids` fit deployments where it cannot. The Claude API assigns them no meaning; your application does. Resolve them only to files staged for the current task, as narrowly as you scope `paths`.